A security team at a hosting company has been verified through Anthropic's Cyber Verification Program and plans to use Claude Mythos 5 in a tool that reviews its own server code for weaknesses. Before rollout, the engineering lead wants to read how the model was tested for safety. She searches for a report devoted to Mythos 5 alone.

The document she needs is the system card, and it is a joint one. Claude Fable 5 and Claude Mythos 5 share a single system card, which covers the safety evaluations and the deployment decisions for both models. Claude Mythos 5 is the same model as Claude Fable 5, offered for defensive cybersecurity work to verified organizations. She should therefore open the card that carries both names and read the safety evaluations there.